Ingrid maintains a saved script that has a worker return a deeply nested JSON report on each insurance-quote module. The shape definition has grown to several screens, and her team runs Claude Code in auto mode, where a classifier reviews actions.

A size limit in Claude Code dynamic workflows concerns her. In these subagent-orchestrating scripts, the `schema` option on an `agent()` call defines the JSON that the subagent returns. From February 16, 2027, a subagent starts in auto mode only when that schema fits within 4,096 characters. Descriptions are left out of the count. A schema above the limit makes the call resolve to `null`.

Ingrid should measure her schema without its descriptions and trim it to 4,096 characters or fewer. If her script ends with `.filter(Boolean)` on `pipeline()` results, it drops every `null`, so calls that exceeded the limit would simply be missing from what the script returns.